**`thread_fingerprint_mismatch` and fixed fields**

`thread_fingerprint_mismatch` is the `error_code` on a 400 that concerns a message thread's fixed fields, the request fields that have to be the same from one request of the thread to the next. A top-level `cache_control` is one of them. Message threads are a beta of the Claude Messages API (header `message-threads-2026-08-12`) that keeps a conversation on the server. The error has two resolutions: send the fixed fields unchanged, or start a new thread with `"thread": {"type": "create"}`.